Several engineers at a recipe and meal planning site sign in to Claude Code with their Max plans, and none of that work appears in the adoption report. The report's author expected rows with `customer_type` set to `subscription` to capture it.

The Claude Code Analytics API returns only usage authenticated against your Claude Console organization. That holds for every record, whether `customer_type` is `api` or `subscription`. When someone signs in to Claude Code with a Claude subscription plan such as Pro, Max, Team or Enterprise, the usage is attributed to their claude.ai organization, and this API doesn't return it.

The report built on `/v1/organizations/usage_report/claude_code` should therefore be described as covering the Console organization only. For Claude Enterprise organizations, Claude Code activity by claude.ai users comes from the Claude Enterprise Analytics API, which uses an Analytics API key instead of an Admin API key.